`ModelContextProtocol` (C#), `com.anthropic:anthropic-java-mcp` (Java), `mcp/sdk` (PHP), `mcp` (Ruby) and `rmcp` (Rust) are the packages to add when wrapping a Model Context Protocol (MCP) server as custom tools for Claude Managed Agents (beta). Custom tools are tools your own code runs. Each package supplies MCP support alongside the Anthropic SDK. Java uses the artifact named above, and the other four install with these commands:

```bash
# C#
dotnet add package ModelContextProtocol
# PHP
composer require mcp/sdk
# Ruby
bundle add mcp faraday event_stream_parser
# Rust
cargo add rmcp --features client,transport-streamable-http-client-reqwest
```